**Briefing: the O'Reilly plugin in the Claude marketplace**

*What it is.* The Claude marketplace carries a plugin listing for O'Reilly, published at claude.com/marketplace/plugins/oreilly. The line under its name reads "Discover O'Reilly's expert learning content", and the page offers an "Add to Claude" link that opens in a new tab.

*What it connects.* The plugin links Claude to O'Reilly's catalog. The listing calls that catalog "extensive" and describes its contents as "high-quality technical and professional skills development resources", so the stated scope covers professional skills as well as technical ones.

*What a user gets.* According to the listing, a person tells Claude what they are looking for and receives top recommendations in return. Four kinds of O'Reilly material are named:

- books
- video courses
- upcoming live events
- curated learning plans

The listing closes that series with "and more", which means the four named formats are not presented as the complete set.

*What tools it lists.* Under the heading "Tools", the O'Reilly listing shows exactly one entry:

```
search_oreilly_content
```

*How the parts fit.* The tagline speaks of discovering content, the description promises recommendations, and the only listed tool has search in its name. All three concern finding O'Reilly learning material, starting from a user's statement of what they want.